**A relayed message mistaken for a finished call**

Say an approval call is still running when your application relays someone's note that reads like a yes. Claude may treat the note as the call's outcome, although it came in a `user` message and your real results travel only in `tool_result` blocks. Logs pasted by a user can be misread the same way. With async tools on Claude Platform, whose results lag their calls, how Claude interprets this outside text should never be what restrains a payment or deploy.